Rill is a plugin listed in the Claude marketplace. It provides skills for developing and querying projects in the Rill business intelligence platform, so the plugin and the platform share a name. Development here means work on Rill project resources such as models, metrics views and dashboards, and querying draws on the plugin's connection to a local Rill Developer server, which handles SQL queries among other tasks.